**ID parameters for risky Claude tools**

An ID parameter lets a risky tool on the Claude API take its sensitive values from the application's own records. Claude supplies the ID, and the function behind the tool looks up the payee, address or URL that belongs to it. An alternative is to check the value against a list that the application keeps. In both designs, a value of this kind is never used straight from Claude's tool call, which is one of the safeguards for risky steps with async tools.